**Self-hosted runner: state after the first turn**

A Claude Code self-hosted runner, the process that executes cloud sessions on your own host, stays up after a session's first turn, and the session remains attached. It exits once it is no longer running any session, not after each turn. You can therefore send a follow-up message straight away, with no restart, for example from the `claude` CLI:

```bash
claude -p "your message" --cloud <session-id>
```

Self-hosted environments are in public beta on Team and Enterprise plans.